**Q: How much markup should I expect to review at a time with `/pdf-viewer:annotate`, and how is each round put together?**

Expect small rounds. The `/pdf-viewer:annotate` command, part of the PDF Viewer plugin in Anthropic's anthropics/knowledge-work-plugins repository, tells Claude to keep proposals to 3–5 annotations per batch so that review is easy. Two more tips shape each round. Claude is told to batch related annotations in one call to the `interact` tool, and to end each batch with the `get_screenshot` command so that you see the result. A highlight on a clause, a note beside it and a DRAFT stamp, for example, make a batch of three that closes with a screenshot.